**`credential_host_restricted`: editing the block entry**

`credential_host_restricted` (`400`) on a credential request to the Claude Tag API (beta, Claude Enterprise only) justifies changing a domain entry only when you need the host and lifting the block is safe wherever the entry's Bundle applies. If you don't need the host, drop it from the request. To lift the block, update the entry so it lists only the hosts that must stay blocked, replacing any wildcard that covers yours. Delete the entry when no such hosts remain. Should the API refuse, make the change in claude.ai.